**Asking Claude a question about a picture in Python**

A question about a photo travels in the same user message as the photo. The message's `content` is a list with two entries: the base64 image block, followed by a text block holding the question. This is the pattern in "Best practices for using vision with Claude," a Claude Cookbook notebook from May 8, 2024, which submits the message through the Anthropic Python SDK method `client.messages.create`.

```python
import base64
from anthropic import Anthropic

client = Anthropic()
MODEL_NAME = "claude-opus-5-5"

with open("../images/best_practices/140.png", "rb") as f:
    data = base64.b64encode(f.read()).decode("utf-8")

content = [
    {
        "type": "image",
        "source": {"type": "base64", "media_type": "image/png", "data": data},
    },
    {"type": "text", "text": "What speed am I going?"},
]
message_list = [{"role": "user", "content": content}]
response = client.messages.create(model=MODEL_NAME, max_tokens=2048, messages=message_list)
```